Network isolation in Claude Code's sandboxed bash tool allows internet access only through a unix domain socket connected to a proxy server running outside the sandbox. The proxy enforces restrictions on the domains that a process can connect to and handles user confirmation for newly requested domains. As Anthropic described it on October 8, 2025, users can allow or disallow specific domains, and those who want further-increased security can customize the proxy to enforce arbitrary rules on outgoing traffic.